**Q: So my Claude Managed Agents analyst writes lovely long Markdown summaries, and I'd like them in Slack. Do I post the text as it is, or does it need some prep?**

The Claude Cookbook's Slack data analyst bot, written in Python, prepares it in two steps. It converts the Markdown with `SlackMarkdownConverter` from the `markdown-to-mrkdwn` package, then shortens anything over 3,900 characters, because Slack's text limit is about 4,000 characters:

```python
from markdown_to_mrkdwn import SlackMarkdownConverter

mrkdwn = SlackMarkdownConverter()
text = mrkdwn.convert(summary)
if len(text) > 3900:
    text = text[:3900] + "\n_(truncated)_"
app.client.chat_postMessage(channel=channel, thread_ts=thread_ts, text=text)
```

`summary` is the agent's final text and `app` is the Bolt for Python app. The length check runs on the converted text, and the appended "_(truncated)_" marker tells readers that the message was cut.